Halfway through a long session, a graduate student who writes simulation scripts realizes that his coding assistant misread an instruction several edits ago. He only noticed after leaving the conversation, opening another terminal window and running `git diff`, the Git command that prints changes not yet committed. Next time he wants to spot the mistake sooner.

Anthropic's changelog presents the `/diff` panel in Claude Code as the answer. According to Anthropic, the panel lets a user review what Claude is doing while it does it and catch a wrong turn early, without switching windows or running `git diff`. The reason is placement and timing: the panel sits beside the conversation and shows uncommitted changes as Claude edits.

To use it, he works in fullscreen mode and toggles:

```
/diff
```